**New to this API. Can I tell whether our team runs Claude Code inside VS Code or a standalone terminal, and whether sessions are local?**

Both answers are in each Claude Code Analytics API record. The `terminal_type` field tells you which terminal or environment Claude Code ran in. Sample values include `vscode`, `iTerm.app` and `tmux`; those are examples, so don't treat them as the full set.

Location is a separate field, `is_remote`. A value of `true` marks usage from remote Claude Code sessions, and `false` marks local ones. This fragment describes local work in VS Code:

```json
"terminal_type": "vscode",
"is_remote": false
```

A developer who uses several environments in one day gets a separate record for each combination, so grouping by these two fields gives you the breakdown.